**Q: We want to keep Zoom Phone's external contacts in step with our own address book, which means reading, creating, changing and removing entries. What permissions does the app have to request?**

Zoom expresses those permissions as granular OAuth scopes, and the External Contacts endpoints use five of them. Reading is split in two: `phone:read:list_external_contacts` lists the contacts, while `phone:read:external_contact` gets the details of one. Creating a contact takes `phone:write:external_contact`, changing one takes `phone:update:external_contact`, and removing one takes `phone:delete:external_contact`. Every scope is offered with an `:admin` and a `:master` ending, for instance `phone:delete:external_contact:admin` and `phone:delete:external_contact:master`. The Zoom plugin in anthropics/knowledge-work-plugins records these in the `granular-scopes.md` file of its oauth skill.